New to infrastructure tooling, a QA analyst has been asked to inspect a teammate's test deployment without breaking it. Which commands only look, and which ones change things? The infrastructure README of anthropics/riv2025-long-horizon-coding-agent-demo, the archived AWS re:Invent 2025 demo, lists five useful AWS CDK commands.

```bash
cdk list
cdk synth
cdk diff
cdk deploy
cdk destroy
```

`cdk list` lists all stacks. `cdk synth` shows the synthesized CloudFormation template, meaning the template that CDK generates from the stack code. `cdk diff` compares the deployed stack with the current state. Those three serve his inspection. `cdk deploy` deploys the stack, and `cdk destroy` destroys it; the README attaches a warning to that last command because it deletes resources. He should leave `cdk destroy` alone unless the teammate wants the deployment removed.